Build tokens at a smart-thermostat company carry `"channel": "stable"` and `"release": {"signed": true}`. Only stable, signed builds should call the Claude API to draft firmware notes.

A Workload Identity Federation rule's `match` block, which decides whether a JWT is exchanged for an Anthropic access token, has a matcher for each. The `claims` matcher maps top-level claim names to exact string values, which suits `channel`. Nested, numeric, boolean, list and map claims need a `condition` written in Common Expression Language (CEL), which suits `release.signed`.

```json
{
  "match": {
    "claims": { "channel": "stable" },
    "condition": "claims.release.signed == true"
  }
}
```

Keeping `channel` out of the expression is deliberate. A CEL condition is a security boundary, and one that evaluates to `true` for more inputs than intended grants broader access than intended. Prefer static matchers whenever they can express the constraint.